Priya, a backend engineer at a logistics firm, has been asked to add interactive forms and tables to the company's MCP server so that they appear inside the chat. She has read the main instructions and wants to know where the deeper material lives.

She is using the `build-mcp-app` skill from the `mcp-server-dev` plugin in the anthropics/claude-plugins-official repository. The skill helps build MCP apps, which are MCP servers that also serve UI widgets rendered inline in chat. Each skill in the plugin ships reference files for the parts that don't fit in its main instructions, and `build-mcp-app` has six in its `references/` folder:

- `iframe-sandbox.md`
- `widget-templates.md`
- `apps-sdk-messages.md`
- `payload-budgeting.md`
- `abuse-protection.md`
- `directory-checklist.md`

In that order, they cover sandbox constraints, HTML scaffolds, the `App` class API, tool-result size caps, rate limiting and caching, and connector-directory submission.